**Will adding the project filter recover every older session?**

*I figured `project_ids[]` guarantees a full history for a project in the new projects experience.*

It recovers some sessions, but it isn't a guarantee. On the Compliance API remote session list for Claude Enterprise (`GET /v1/compliance/apps/sessions/remote`), sessions that started before November 13, 2026 can be left out whether or not you filter by project.

The filter matters for two groups that an unfiltered list omits. One is sessions that started before the Compliance API covered these projects for your organization; use the filter to list those. The other is runs of the project's Claude Code scheduled tasks that have a session of their own, which the filter can return if they started on or after November 24, 2026.